**Q: We set a custom conversation retention period, and our Security posture attestations have end dates. So the old ones get wiped one way or the other, right?**

Neither event deletes them. An attestation on the Security posture page in claude.ai, which records your standing on a security control, consists of fields (such as the control, value and dates) and a comment (the written answer saved with it).

When the attestation reaches its end date, or ends automatically, Anthropic keeps both parts. The passing of your organization's custom conversation retention period leaves both parts stored as well. Storage continues until someone clears the attestation or Anthropic deletes the fields and comment together with your organization.